**Why do I see both 32% and 27% quoted as the saving from Haiku subagents?**

The two numbers count different costs in Anthropic's internal coding benchmark on Claude Managed Agents. Both compare Claude Opus 5.5 alone against a Claude Opus 5.5 orchestrator using Claude Haiku 5.5 subagents and a 113-word delegation system prompt, all at `medium` effort.

Agents in the benchmark used two custom tools, a shell and a file editor, and their calls passed through an extra check belonging to the evaluation's safety setup. The headline costs omit that check, which yields the 32% saving (95% interval 29% to 35%). Once the check's cost is included, the saving becomes 27%, with an interval of 25% to 30%.